# Worked example: two questions in one TypeScript Agent SDK session

This example uses streaming input in the TypeScript Claude Agent SDK, package `@anthropic-ai/claude-agent-sdk`, to ask two questions in one session and get a separate answer to each.

The `prompt` passed to `query()` is an async generator that yields `SDKUserMessage` objects. A text message has `type: "user"`, a `message` holding `role: "user"` and a `content` string, and `parent_tool_use_id: null`.

```typescript
import { query, type SDKUserMessage } from "@anthropic-ai/claude-agent-sdk";

let release!: () => void;
const firstAnswered = new Promise<void>((resolve) => {
  release = resolve;
});

async function* messages(): AsyncGenerator<SDKUserMessage> {
  yield {
    type: "user",
    message: { role: "user", content: "What does a load balancer do?" },
    parent_tool_use_id: null,
  };

  await firstAnswered;

  yield {
    type: "user",
    message: { role: "user", content: "Give one example." },
    parent_tool_use_id: null,
  };
}

for await (const message of query({ prompt: messages() })) {
  if (message.type === "assistant") {
    for (const block of message.message.content) {
      if (block.type === "text") {
        console.log(block.text);
      }
    }
  } else if (message.type === "result") {
    console.log(`Finished: ${message.subtype}`);
    release();
  }
}
```

After its first `yield`, the generator pauses on `await firstAnswered`. The `for await` loop over `query()` holds the other end of that promise. When a message with `type === "result"` arrives, the loop calls `release()`, the promise resolves, and the generator yields the second question. The result message closes a response and carries a `subtype`, such as `success`.

Claude's text arrives in messages whose `type` is `"assistant"`. The blocks sit in `message.message.content`, and those with `block.type === "text"` hold the words to print.

Both questions are hard-coded here. In an application with a live user, make the generator wait between yields for the next message from that user.